Anthropic's Claude Science adoption roadmap says a strong signal that a pilot is working is champions starting to save their own skills. In its examples, a bioinformatician wraps the lab's internal normalization pipeline as a skill so that every future session inherits it, while a group lead wraps the API of the lab's LIMS (laboratory information management system). Those skills become the lab's catalog and can be shared across the organization.